**When a member leaves a HIPAA organization**

Wipe the computer of a departing member, and leave full-disk encryption enabled on members' machines. These two practices apply to Claude Enterprise organizations on the unified HIPAA configuration, where local Claude Code and Cowork sessions leave data on each computer. They matter because the built-in automatic cleanup is triggered only by a member opening the app, so it can't be counted on for a computer where nobody launches Claude Code or Cowork again.